# Decision guide: asking for client input in an MCP server that uses tasks

An MCP server that supports the Tasks Extension (SEP-2663, created 2026-04-27, status Final) has two ways to get input from the client. The deciding question is whether the task exists yet. SEP-2663 records the design as accepted, and the current MCP specification governs anything changed since.

The dividing line is the `CreateTaskResult`. When a `tools/call` request arrives, the server uses its own logic to decide whether the work becomes a task. If it does, the server immediately sends a result with `"resultType": "task"` plus `taskId`, `status` (for example `"working"`), `createdAt`, `lastUpdatedAt`, `ttlMs` and `pollIntervalMs`.

| When the input is needed | Mechanism | Where it happens |
| - | - | - |
| Before returning `CreateTaskResult` | Multi round-trip requests (SEP-2322) | On the original request |
| While the task executes | `inputRequests` / `inputResponses` | `tasks/get` and `tasks/update` |

**Choose the SEP-2322 flow** if the answer has to arrive first, for instance when the server needs it to decide whether to proceed at all.

**Choose task input requests** if the work is already running. The server switches the task's status to `"input_required"` and places the payload, such as an elicitation (a request for the user to supply information), in the `inputRequests` field of its next `tasks/get` response.

The two mechanisms are easy to confuse because their structures look alike, but they are separate. A task's `inputRequests` reach the client through `tasks/get`, and the client satisfies them by sending `tasks/update`. Retrying the original method, such as `tools/call`, does not fulfil them.